A chess-commentary service has grown its Claude API test set to 1,500 positions with reference answers. A duplicate-checking script and a 40-case close read are done, but the developer wants a judgment on every remaining case.

Tier 3 of an eval case-set audit, meant for sets beyond a few hundred items, is a per-case LLM auditor. Make one isolated model call per case with a tight audit prompt containing the case's prompt, its reference answer and a description of the grader. Collect a structured verdict, then aggregate:

```
{"case_id": "...", "flags": {"ambiguous": {"flagged": bool, "reason": "..."}, ...}, "overall": "ok" | "review" | "broken"}
```

Cluster the verdicts by flag type and surface the top issues with example case IDs. The cost is roughly N cheap-model calls for N cases, so about 1,500 here. Anyone running it on another person's behalf should offer it with a cost estimate and ask first.